A producer for a community radio station runs a panel call that is streamed to the public. She wants a control app that acts while the call is running: adjusting the stream, removing a stray message and operating the meeting controls.

Zoom's classic OAuth scopes place these live-meeting actions under the general meeting write permissions. In the reference kept by the Zoom plugin for Claude in anthropics/knowledge-work-plugins, both `meeting:write` and `meeting:write:admin` list Use in-meeting controls, Update a live meeting message, Delete a live meeting message, Update a livestream and Update livestream status. They also list Add a meeting app, Delete a meeting app and Update participant Real-Time Media Streams (RTMS) app status. Her app would request `meeting:write`, described as "View and manage your meetings", for panels she hosts, or `meeting:write:admin`, "View and manage all user meetings", to act across users.